A Messages API request containing the `web_fetch` tool may be rejected with a 400 `invalid_request_error` whose message says web fetch is not enabled. That is the result when an organization admin has switched the tool off for the whole organization. The switch is in the Claude Console, on the Capabilities page. Admins who prefer to restrict web fetch while leaving it on can define allowed or blocked domains in the same place.